**`too_many_requests` and `max_uses_exceeded` both show up in my web fetch logs. Same thing?**

They are different. In the Claude API's web fetch tool, `too_many_requests` means a rate limit was exceeded. `max_uses_exceeded` means the maximum number of web fetch tool uses was exceeded. On the Messages API, the tool definition accepts a `max_uses` setting:

```json
{ "type": "web_fetch_20250910", "name": "web_fetch", "max_uses": 5 }
```

Two more operational codes are worth tracking beside them. `url_not_accessible` reports that fetching the content failed because of an HTTP error, and `unavailable` reports that an internal error occurred.

All four appear as the `error_code` of a `web_fetch_tool_result_error` in the body of a 200 response. Claude receives the error result and continues the turn.